The pre-meeting and post-meeting skills in Claude for Financial Advisors, a Claude Cowork plugin, cover both sides of a client meeting. Given a household name or email and a timeframe, pre-meeting prepares a complete prep document for a client review, whether the review is quarterly, annual or ad hoc. Given a meeting from the meeting-intelligence tool or the CRM, for example Zocks or Wealthbox, post-meeting turns it into next-best-action follow-up with no drafting required.